A team that keeps tagging blocks with `cache_control` and still gets no cache reuse from the Claude API should examine the order of its content. Markers do not compensate for a bad ordering, because any change invalidates whatever is rendered after it, marked or not. Once the content is ordered correctly, most caching comes without further effort. The thing to design around is the prefix-match constraint of prompt caching, and the place to apply it is the code that builds the prompt.